**Q: Our reverse proxy sits in front of an OpenTelemetry Collector and logs traffic from lots of senders. Is there something in the request that shows it came from the Claude API's span export?**

Look at the user agent. Every request in which the Claude API delivers OpenTelemetry spans to a destination, meaning the OTLP endpoint you registered, includes this header:

```
User-Agent: Claude-Platform
```

Searching the proxy's logs for that value picks out those delivery requests. It is a different identifier from the one on the spans themselves: inside your observability platform, you find the API's spans by filtering on `service.name` = `claude-platform`, in lowercase.